**Allowed egress hosts** is the field in the in-app configuration window of Claude Desktop on third-party (3P) that edits the egress allowlist, `allowedEgressHosts`. It is found under **Capabilities**. After editing the hosts, click **Apply Changes** and then **Save & Restart**. To return the key to its unset state, empty the list first and then select **Not set**.